Sending a first message to Claude from a terminal takes three flags: `--model` for the model, `--max-tokens` for the token limit, and `--message` for the role and content. The reply arrives as the complete Messages API object, which includes `id`, `model`, `type`, `role`, `content`, `stop_reason` and `usage`. In an installed and signed-in `ant` CLI, those flags go on `ant messages create`:

```bash
ant messages create --model claude-opus-5-6 --max-tokens 1024 --message '{role: user, content: "Hello, Claude"}'
```